Dev joined a mobile team whose shared repository turns on a Claude Code plugin for everyone. He doesn't want it on his laptop, and he doesn't want to change the setup for his teammates. His first attempt was to set the plugin to `false` in `~/.claude/settings.json`, but it kept loading.

That attempt fails because of precedence. The project's `.claude/settings.json` sets the plugin to `true`, and project settings override user settings. Claude Code shows this on the plugin's row as `Disabled in ~/.claude/settings.json but still loads`.

The file to edit is `.claude/settings.local.json`, which has higher precedence than the project file. Dev sets the plugin's id to `false` there, and this opts his machine out of the project-enabled plugin. The shared `.claude/settings.json` needs no edit. This fix is for the case where project settings are the source that enables the plugin.